An engineer at a logistics company, Dmitri, runs a route-planning server over the Streamable HTTP transport of the Model Context Protocol (MCP). He notices that when users close the dispatch screen, heavy calculations keep running, because his code waits for an explicit "stop" message that never arrives.

That message is not coming by design. Under MCP version 2026-07-28, on Streamable HTTP a client cancels a request by closing the SSE response stream for it. The server MUST treat a client disconnect as cancellation of that request. No `notifications/cancelled` message is required or expected on this transport.

Dmitri's fix is to watch each request's response stream for a disconnect and treat that event as the cancellation of the route calculation. The rule is specific to Streamable HTTP: on stdio, clients do send `notifications/cancelled`.